Picture two report reads made to work out Claude API per-token rates. The cost endpoint of the Usage and Cost Analytics API returns a refresh value of 03:00 UTC on the 12th, while the usage endpoint returns 23:00 UTC on the 11th. The range may not end later than the earlier of those, and both of its ends belong on UTC midnights. The latest valid end is thus 00:00 UTC on the 11th. That end is the `ending_at` parameter, and the values that limit it are each endpoint's `data_refreshed_at`.